A publicly routable IP address behind the server's hostname is a prerequisite for getting Claude's pull request reviews on a self-hosted GitHub Enterprise Server (GHES) instance. Hostnames that resolve to internal or private network addresses are unusable, because the reviewing service reaches the server across the internet. The service with this requirement is Code Review for Claude Code, offered on Team and Enterprise plans to organizations without zero data retention enabled.